A batch of castings has been flagged, and the fault traces to the foundry that made them. The commodity manager wants names of other foundries to ask for prices, and his first instinct is to leave the offending one off.

The Claude for Manufacturing plugin's supplier-quote-request skill keeps it on. The skill builds its candidate supplier list from the existing qualified suppliers for the commodity, taken from the ERP vendor records, plus the current supplier for comparison. Where the trigger was a supplier-caused flag, the implicated supplier stays on the list, clearly marked. The skill gives two reasons. The buyer needs to see the incumbent's price next to the alternates, and sometimes the answer is a corrective action with the incumbent rather than a switch to someone else.